**The agent's tool server can't be reached**

Aiko runs marketing operations. Her agent pulls campaign numbers each Monday through an external tool server, and this week the scheduled job paused itself. Her developer began by rotating credentials, which changed nothing.

The job is a Claude Managed Agents deployment (beta): an agent bound to an environment and a cron schedule. The tool server is an MCP (Model Context Protocol) server. The deployment object explains the auto-pause:

```json
{
  "status": "paused",
  "paused_reason": {
    "type": "error",
    "error": { "type": "mcp_egress_blocked_error" }
  }
}
```

`mcp_egress_blocked_error` means that an MCP server host used by the deployment's agent is blocked by the environment's network policy. The place to look is the network policy of the environment named in the deployment's `environment_id`, compared with the hosts of the MCP servers that the agent uses.